A release manager has a build pipeline that is misbehaving and many dashboards open. He asks where to look first and when he can quit looking.

Anthropic's oncall-kit answers with a fixed order in its fictional example triage reference for CI runner infrastructure, `skills/triage/references/runner-infra.md`:

1. Scope by runner class: is one class of build machine affected, or all of them?
2. Run the provider stockout check, looking in `{{logs}}` for provisioning errors over the last 2h.
3. Build a timeline of runner-image updates, pool-size changes and scheduler deploys in the window, from `{{deploys}}` and `{{code}}`.
4. Read one dead job's full log.

The checks run in that order, and the stopping rule is explicit: "stop when the timeline explains the symptom." If step three accounts for what he sees, he is done with the first checks.